Enterprise Frontier Safeguards (EFS), Anthropic's program for detecting sophisticated misuse of AI, was shown to KPMG early. Asked for his reaction in November 2026, KPMG US Vice Chair Todd Lohr said data retention stood out: KPMG will be able to keep data within its organization and still have access to frontier models. He called this critically important because KPMG is the trustee of its clients' data in some of the most sensitive, regulated environments, and must always act in view of how clients want their data used and what KPMG can use it for.